**Decision guide: choosing a skill in the RingCentral plugin for Claude**

The marketplace listing for the RingCentral plugin on claude.com names skills that include call-followup-email, call-recap, colleague-lookup, communications-brief, fax-inbox and manage-adaptive-cards. The questions below help decide among three of them, based on how the listing describes each.

*Is the need about one particular call?* Choose call-recap. It locates a specific recent call and summarizes it using AI notes and transcript excerpts, and it reports whether a recording was made. The search covers the authenticated RingEX Phone user's own call history, so the call should be one that appears there.

*Is the need about a stretch of time across several channels?* Choose communications-brief. This skill builds a RingEX Phone communications brief out of six kinds of data: recent calls, SMS, voicemail, contacts, presence and the message store. The user sets the period, with examples including the last 24 hours, the last 3 days and the last week. Someone catching up after several days away would fit this case better than the single-call one.

*Does the task involve an Adaptive Card in RingCentral Team Chat?* Choose manage-adaptive-cards, which can compose, post, update and delete cards on behalf of the authenticated user. Check the design against the supported contract first, since the skill works only within it:

- The card version is 1.3.
- The only actions are Action.OpenUrl and Action.Submit.

A card that meets both conditions is inside the skill's scope, and one that needs any other action type is not.